Context editing removes old content from a Claude API conversation according to a rule. What it clears is old tool results or old thinking blocks, and it clears them instead of summarizing them. Compaction is a different feature: in both of its beta kinds, on demand and at a token threshold, Claude writes a summary on the server that replaces the older turns.